Claude's code execution tool, added to a `/v1/messages` request as `code_execution`, runs in persistent containers, which makes it a stateful feature. Its container data is retained for up to 30 days. The tool is marked "No" for zero data retention (ZDR), covering both Legacy ZDR and the beta EFS ZDR (Enterprise Frontier Safeguards), and it is also marked "No" for HIPAA readiness.